**Worked example: a bridge question with the Allium plugin**

Suppose an analyst using the Allium plugin for Claude wants a report page on flows through Wormhole and Across. The stages below show which part of the plugin each piece of the task matches, going by the plugin's marketplace listing.

**Method.** Wormhole and Across are both named in bridge-analysis, the plugin's methodology playbook for cross-chain bridge and messaging-protocol data on Allium. The same playbook would apply if the analyst turned to CCTP, LayerZero, canonical/application bridges or general lock-and-mint flows.

**Data source.** The analyst has not yet chosen where the numbers come from. Selecting a new data source for a query or analysis is the case in which data-matching is described as required. That component matches the question to the right Allium table, metric, dashboard or realtime endpoint.

**SQL.** The analyst wants figures in dollars across several chains. Multi-chain logic and USD pricing are among the examples given for the sql-expert agent, next to joins, CTEs (common table expressions) and window functions. The agent writes, debugs or optimizes SQL against Allium's blockchain data and is meant for anything past a single-table lookup.

**Visuals.** With queries in Allium Explorer, the analyst asks for a sankey on one result and a value card on another. The explorer-visuals component attaches these, and it also covers a chart, graph, pie, table, map or treemap.

**Report page.** The queries now exist, which is the condition for the dashboard-builder agent. It creates or updates an Explorer dashboard when the user asks for a dashboard, a report page, or a set of charts laid out together.